One flag appears twice in a car-rental assistant's OpenAI SDK code: `strict: true` on the function that reserves a vehicle, and again on the JSON summary shown to the customer. The developer expects both to be honored when testing Claude.

Claude's OpenAI SDK compatibility layer treats the two places differently. In `response_format`, the field that sets the shape of the reply, the only accepted form is `json_schema` with `strict: true`. Setting `json_object` or `text` there returns a 400 error. The summary request is therefore in the right form.

On function calling, `strict` is ignored. The tool use JSON, meaning the arguments that Claude produces for the reservation function, is not guaranteed to follow the supplied schema. When those arguments must conform, the developer should move that call to the native Claude API and use structured outputs for schema enforcement.